**Q: How long should an AI agent keep what it remembers?**

Anthropic's Zero Trust for AI Agents guide answers with context retention policies, which limit how long sensitive context persists. It recommends applying time-to-live values to memory and automatically expiring unverified memory, so that poisoned content cannot remain active indefinitely. The period should vary with risk. High-risk context, such as external inputs or unverified tool outputs, gets a shorter retention period, which the guide says reduces exposure without disrupting core operational data. In practice, an unverified result returned by a tool should expire sooner than the agent's core operational data.